**Q: Surely the newer model keeps every service option the older one had? We run Claude Opus 4.8 on Priority Tier and I assumed `claude-fable-5-2` would just inherit it.**

That assumption is wrong for Priority Tier. Claude Opus 4.8 supports it, and Claude Fable 5.2 doesn't. Changing the model ID from `claude-opus-4-8` to `claude-fable-5-2` moves those requests to a model where Priority Tier isn't supported. An organization with a Priority Tier commitment should plan capacity separately for the traffic it moves to Claude Fable 5.2. Check your rate limits for Claude Fable 5.2 as part of that plan, before production traffic shifts.